**Claude Opus 5.6 and the Fable and Mythos models**

Claude Opus 5.6 has a lopsided relationship with Claude Fable and Claude Mythos. It can use thinking blocks (earlier-turn reasoning) from Fable 5.2 and Mythos 5.2, yet neither of those models can use the blocks it writes. In fact, Opus 5.6 is the sole reader of its own blocks. Its reach stops at version 5.2: thinking from Fable 5.1, Mythos 5.1, Fable 5, and Mythos 5 is unreadable to it and gets dropped for that request without an error.